**Q: Can you show a real example of an MCP server asking the user for a value, say a GitHub username, and what the client sends back?**

With Multi Round-Trip Requests in the 2026-07-28 Model Context Protocol specification, the server puts an elicitation, a request for user input, into the `inputRequests` map of its `InputRequiredResult`:

```json
{
  "github_login": {
    "method": "elicitation/create",
    "params": {
      "mode": "form",
      "message": "Please provide your GitHub username",
      "requestedSchema": {
        "type": "object",
        "properties": { "name": { "type": "string" } },
        "required": ["name"]
      }
    }
  }
}
```

After prompting the user, the client answers in its `InputResponses` map under the same key, `github_login`. The `content` supplies the `name` string that `requestedSchema` required:

```json
{
  "github_login": {
    "action": "accept",
    "content": { "name": "octocat" }
  }
}
```

The client includes this answer when it retries its original request.